**Bringing existing personal accounts into the organization**

At an architecture studio, many designers signed up for Claude on their own with their work email addresses. Tomás, the systems lead, verified the studio's domain for Claude Enterprise and expected those accounts to appear under the company. They didn't.

Verifying a domain doesn't move accounts. That job belongs to domain claiming, a separate and optional step in Claude Enterprise. Turning claiming on moves the personal accounts on the verified domain into the organization.

Three things must be in place first:

- restricted organization creation
- enforced single sign-on (SSO)
- user provisioning through SCIM (System for Cross-domain Identity Management, automatic sync from the identity provider) or Just-in-Time (JIT, accounts created at first SSO login)

Manual invitations alone don't meet the provisioning requirement. Claiming cannot be reversed, so Tomás should settle the decision before switching it on.